**Messages sent to Claude by an interactive connector's app**

An interactive connector's app, the service interface shown in a Claude conversation, can send Claude a message. Claude acts on it only with the user's agreement, which the user gives by allowing the message or by sending it personally from the message box. Selecting **Always allow** for an app's messages lets Claude act on later ones without asking. To make Claude ask again, the user changes this under the connector's tool permissions.